**Q: Isn't the Email List Growth - Automations.app plugin for Claude really just a popup tool?**

No, popups are only one part of it. The plugin's listing in the Claude marketplace names ten areas across its 16 skills: email list building, lead generation, signup popups, triggers, audience targeting, content gates, embedded signup forms, lead magnets, ebooks and landing pages. Some of these involve no popup at all. A lead magnet, for example, is an item offered in exchange for a signup, such as a checklist or template, and an embedded signup form sits inside the page itself.